A cookbook author scripts recipes into Word and finds that the second recipe's steps begin at 6 rather than 1. The resume-generator demo's `docx-js.md` tutorial (anthropics/claude-agent-sdk-demos) explains that in the `docx` JavaScript library each numbering reference is an independent list: the same reference continues numbering, and a different one restarts at 1. Each separate numbered section therefore needs a unique reference name, such as the tutorial's `first-numbered-list` and `second-numbered-list`.

Her ingredient bullets also come from the numbering configuration, never from unicode symbols. They need the `LevelFormat.BULLET` constant, not the string "bullet", plus `text: "•"`:

```javascript
numbering: {
  config: [
    { reference: "bullet-list",
      levels: [{ level: 0, format: LevelFormat.BULLET, text: "•", alignment: AlignmentType.LEFT,
        style: { paragraph: { indent: { left: 720, hanging: 360 } } } }] }
  ]
}
```

Each item then uses `numbering: { reference: "bullet-list", level: 0 }` on its Paragraph.